**Can I plan around a single retention period for everything the Compliance API returns?**

No. Data accessible through Anthropic's Compliance API follows its own retention model, which sits outside the legacy zero data retention (Legacy ZDR) and HIPAA arrangements, and the period differs by data type. The Activity Feed retains data for 6 years. Remote session transcripts, which come from Cowork in the cloud and Claude Tag, have no default retention period, so the Activity Feed's 6-year figure should not be applied to them. Anthropic's retention and deletion guidance for remote session transcripts covers how those are handled. Plan for each data type separately.